**Best way to install Claude Desktop on Ubuntu?**

Anthropic's apt repository is the highly recommended route for Claude Desktop on Linux (beta), because updates then arrive through your normal package updates. On Ubuntu 22.04 LTS+ or Debian 12+, open a terminal and run:

```
sudo curl -fsSLo /usr/share/keyrings/claude-desktop-archive-keyring.asc https://downloads.claude.ai/claude-desktop/key.asc
echo "deb [signed-by=/usr/share/keyrings/claude-desktop-archive-keyring.asc] https://downloads.claude.ai/claude-desktop/apt/stable stable main" | sudo tee /etc/apt/sources.list.d/claude-desktop.list
sudo apt update && sudo apt install claude-desktop
```

The first command downloads the signing key, the second adds the repository, and the third installs the package. Afterward, launch Claude from your applications menu or run `claude-desktop` from a terminal, then sign in.